# Briefing: Money, Owners and Timing in the `ai-readiness` Skill

**Subject.** The `ai-readiness` skill (Portfolio AI Readiness) belongs to the private-equity plugin in Anthropic's financial-services GitHub repository. It has Claude rank AI opportunities across portfolio companies and give each company a gate result of Go or Wait.

**What sets the order.** Opportunities are to be ranked by dollars, and excitement does not count. The skill makes the point with an accounts payable (AP) automation that it calls boring: saving $400k at a $40m revenue company, that project beats a flashy customer-facing chatbot every time.

**What overrides the dollars.** A large figure does not earn a Go by itself, because the skill regards ownership as the real gate. Its reasoning is that "a quick win with no internal owner dies in 90 days." Where nobody on the company's management team wants the project, Claude is instructed to mark it Wait regardless of the dollar size.

**What sets the urgency.** The hold period, meaning the time left before the firm exits the investment, drives how quickly a project must pay off. The skill contrasts two cases:

- A company 3 years from exit can afford a foundational data project.
- A company 12 months out needs something that shows up in the LTM EBITDA for the CIM, and otherwise the project should be skipped.

LTM EBITDA is earnings before interest, taxes, depreciation and amortization over the last twelve months. The CIM is the confidential information memorandum prepared for prospective buyers.